The approval gate in Anthropic's assistant-ui Managed Agents quickstart appears when a session parks on a `bash` call and waits for a decision. The reducer, which converts session events into messages, stamps `approval: { id }` onto that tool-call part and sets the message status to `requires-action`. assistant-ui needs nothing more to render the gate. The terminal card shows the exact command with Allow and Deny beneath it, and Deny takes an optional note. After a reload the buttons return, because the pending request is in the event log and not in browser state.